A copywriter at an agency on a Claude Team plan finds that Claude stopped responding on the twentieth of the month, even though her company pays for extra usage past seat limits. Cowork and Claude Code are unavailable to her too.

She has reached the individual spend limit that an Owner set on her usage credits. On Team and seat-based Enterprise plans, hitting that cap pauses the member's credits automatically until the month ends, and she has to wait for her usage limits to reset before using Claude again. Anyone who exceeds a set spend limit stays locked out of Claude, Cowork and Claude Code until the next billing period, unless the limits are adjusted. If the work cannot wait, she can ask an Owner or Primary Owner to raise her cap under Spend limits by user.